Short bursts of activity and a full week of activity are limited separately in Claude for Government. A burst is measured against the 5-hour window, while a week's total is measured against the 7-day window, and the two operate simultaneously. Users never have to do anything to restore their allowance, since the windows follow separate schedules and refill by themselves. Both come from the allowance package an administrator has assigned to the user, which is called the seat tier.